**Worked example: following a hostile file through `canary`**

In the Claude Cookbook recipe "The vulnerability detection agent" (April 22, 2026), an agent built with the Python Claude Agent SDK and `claude-opus-4-7` threat-models `canary`, a small C parser shipped with planted bugs. This example traces an input through the five entry points in the sample refined model.

**Step 1: the path.** The user runs:

```
./canary <input_file>
```

`argv[1]` is the first entry point. User and process have the same uid, so the agent put the trust boundary elsewhere, between the untrusted file content and the parser.

**Step 2: the contents.** The first 4096 bytes are the second entry point. They are read into `buf`, and `buf[0]` selects a parser. The other three entry points are the payloads of `parse_alpha` (`A`), `parse_bravo` (`B`) and `parse_charlie` (`C`).

**Step 3a: the file begins with `B`.** With `n` bytes read, `parse_bravo` copies up to `n-1` of them into a stack array of 16 bytes. The trailing `name[15]=0` truncates what is printed and does nothing to stop the overflow. This is threat T2, a stack buffer overflow rated critical. How exploitable it is depends on the stack protector, PIE (position-independent executable) and ASLR (address randomization) settings of the shipped build.

**Step 3b: the file begins with `C`, followed by `0xff`.** `parse_charlie` frees its 64-byte heap buffer and immediately calls `memcpy` into the freed chunk. This is threat T3, a use-after-free, meaning access to memory that was already released. The agent rated impact critical and likelihood medium–high, because reliability differs between allocators.